To save time, Yusuf wrote a shell script that calls `claude -p` and asks Claude to send a sample contract to his e-signature connector. The script finishes cleanly, Claude shows no error, and the contract never shows up in his product.

`claude -p` runs Claude Code in print mode, which is one cause of a file transfer (an experimental MCP extension for connectors) that silently moves nothing. Yusuf should start an interactive session instead and make the request there.

If the interactive session also moves no file, he may be signed in to another organization. He runs `/status` at the Claude Code prompt to check, and then signs in with the account that he added the connector to.